An engineer on a pharmacology study tool pastes five backup models into a config, repeats one under an alias for a second try, and gets a 400 error from the Claude API. The request uses server-side fallback (beta, header `server-side-fallback-2026-07-01`), where a `fallbacks` list names the models to try after a safety classifier's refusal.

A list must contain between 1 and 3 entries, and going outside that range returns a 400 error. The entries run in the order written. Each gets one attempt, after which the next entry runs.

Duplicates are compared after aliases resolve, so an alias can't repeat another entry or the requested model. Every entry must also be among the permitted fallback models of the requested model. The fix is to trim the config to at most three distinct permitted models, with the preferred one first.